**The `/callback` route in the Zoom plugin's state + PKCE example**

The `/callback` route in the state + PKCE example of the partner-built Zoom plugin (Anthropic's knowledge-work-plugins repository) works in three steps. It first compares the `state` returned by Zoom with `req.session.oauthState` and answers HTTP 403 "CSRF detected" on a mismatch (CSRF is Cross-Site Request Forgery). If they match, it exchanges the authorization code for tokens together with the stored PKCE `code_verifier`. Last, it deletes both session values.

```javascript
app.get('/callback', async (req, res) => {
  const { code, state } = req.query;

  if (state !== req.session.oauthState) {
    return res.status(403).send('CSRF detected');
  }

  const code_verifier = req.session.pkceVerifier;
  const tokens = await exchangeCode(code, code_verifier);

  delete req.session.oauthState;
  delete req.session.pkceVerifier;
});
```